Hoping to sketch a Zoom integration this afternoon, a computer science student named Emeka realizes he hasn't connected any live Zoom services to Claude. He wonders whether the Zoom plugin is any use until he does.

He can start now. The Zoom plugin, found at `partner-built/zoom-plugin` in Anthropic's `anthropics/knowledge-work-plugins` repository, works standalone from its bundled skills, which are kept under `skills/`. The MCP servers are an addition to that. The plugin's README says it gets "supercharged" when Claude can use the bundled Zoom MCP servers from `.mcp.json`.

Emeka can therefore plan with the skills alone today and set up the servers later. For a description of the connectors, the README points to `CONNECTORS.md`.